**A teammate shared a really handy Claude skill with me, and I'd love for the whole company to have it. I figured anything in my skills list was mine to publish. Can I push it out to everyone?**

You can't publish that one. The "Publish to org" button in Claude, on Team and Enterprise plans, works only for skills you created yourself. Three kinds are excluded: skills someone shared with you, Anthropic's built-in skills, and skills you installed from your organization's library. Your teammate's skill falls into the first group. For skills you did create, publishing also depends on an owner having turned on your organization's Publishing setting.